A developer building an agent that writes reports for executives has the analysis part working, but her drafts stop abruptly after the recommendation. She asks what a finished report could contain at the end.

For a worked example she can open `hiring_decision.md`, the sample report in the chief of staff agent example of the anthropics/claude-cookbooks repository, written about the made-up company TechStart Inc. After its GO, PAUSE and ABORT decision framework, three parts follow. Expected outcomes come first, listed by quarter for Q3 2024, Q4 2024 and Q1 2025. Immediate action items come next, grouped under "This Week", "Next Week" and "Within 30 Days"; one item has the CFO confirm Q2 revenue numbers and growth rate. Seven key takeaways for leadership finish the content, including "Management Matters" and "Series B is Non-Negotiable". Together the three parts give her readers a forecast, a task list and a summary.